**Where do I put the MCP server's name or ID on a vault credential?**

*I expected `anthropic_beta_vault_credential` to point at my agent's server by some reference, the way other Terraform resources link up by ID.*

The pairing doesn't work by name or ID. The API matches a vault credential to an agent's MCP server by URL alone. In the Anthropic Terraform provider (beta), that means the credential's `mcp_server_url` must be the same URL as the entry in the agent's `mcp_servers`. If the two differ, the credential doesn't match that server. One way to keep them identical is to define the URL once and reference it from both resources:

```hcl
locals {
  tickets_mcp_url = "https://mcp.example.com/tickets"
}
```

Use `local.tickets_mcp_url` for `mcp_server_url` and for the URL in the agent's `mcp_servers` entry.